**Q: How does the clinical-trial-protocol skill say bad data and repeated slip-ups get caught?**

Those fall under quality control in Section 10.8 of Anthropic's clinical-trial-protocol skill (anthropics/healthcare repository). The electronic case report form (eCRF) runs automated edit checks for range, consistency and logic. When data are out of range or inconsistent, the system generates a query, and the site responds with a correction or an explanation.

All protocol deviations are documented and tracked, and recurring ones trigger corrective and preventive actions (CAPA). The protocol also defines quality metrics, namely query rates, deviation rates, enrollment rates and monitoring findings. These are tracked over time and reviewed at study team meetings.